**Self-test: place each class in its Claude API Java SDK package**

Name the package for each item before reading the answers.

1. `MessageBatchIndividualResponse`
2. `AnthropicBeta`
3. `JsonSchemaLocalValidation`
4. `StreamResponse`
5. `ToolTextEditor20250728`
6. Any class whose name matches `BetaTool*`

**Answers**

1. This is a Batch API type, so its package is `com.anthropic.models.messages.batches`. `BatchCreateParams`, `MessageBatch` and `BatchResultsParams` are its neighbors there. The answer `com.anthropic.models.messages` misses the final segment.

2. The beta-flag constants are defined in `AnthropicBeta`, and the class is imported from `com.anthropic.models.beta`. It is easy to guess `com.anthropic.models.beta.messages`, but that longer package is the one for beta-endpoint types.

3. The package is `com.anthropic.core`, which also provides `JsonValue` and `JsonField`.

4. The full name is `com.anthropic.core.http.StreamResponse`. Unlike the three `Json*` classes in the previous answer, it has `.http` in its path.

5. Non-beta tool classes follow the pattern `Tool*` and live in `com.anthropic.models.messages`. `ToolBash20250124` is another member of that group.

6. `BetaTool*` classes are beta-endpoint types and are found in `com.anthropic.models.beta.messages`, apart from the non-beta `Tool*` classes.

The first five answers, written as imports:

```java
import com.anthropic.models.messages.batches.MessageBatchIndividualResponse;
import com.anthropic.models.beta.AnthropicBeta;
import com.anthropic.core.JsonSchemaLocalValidation;
import com.anthropic.core.http.StreamResponse;
import com.anthropic.models.messages.ToolTextEditor20250728;
```